A user with no email, CRM or marketing automation tool connected can still build a drafted sequence by hand, using copy-paste-ready emails and a checklist that works in any email platform:

1. Create the automation or flow
2. Set the enrollment trigger
3. Add each email with the specified delays
4. Configure branching and exit conditions
5. Set up tracking for the recommended metrics

Claude is instructed to supply both by the email-sequence skill in Anthropic's Marketing plugin.